Scanning the talent market for particular roles and producing hiring advice is a job that the chief of staff agent example in Anthropic's `anthropics/claude-cookbooks` GitHub repository assigns to a dedicated command. Its description reads:

```
description: Scan the talent market for specific roles and provide hiring recommendations
```

The command carrying that description is named `talent-scan`, and its definition is kept in the example's `.claude/commands` directory, at the full path `claude_agent_sdk/chief_of_staff_agent/.claude/commands/talent-scan.md`.